`inference.thinking_binding` lets a self-hosted Claude Managed Agents server keep a model's earlier thinking when it calls a model gateway with the `anthropic-messages` format. Order matters here. First check that the gateway forwards the `anthropic-beta` header and the `thinking.block_binding` request field, because turns can fail if it doesn't. Then set the value to `true`:

```yaml
inference:
  thinking_binding: true
```